**Symlinked working directories and AGENTS.md in Claude Code**

Deciding whether a file lies inside the working directory works differently for the two kinds of instruction file in Claude Code. The engine first resolves a symlinked alias of the working directory and then makes the decision. For `AGENTS.md`, no such resolution takes place, and paths are matched as they are spelled. The spelling-based comparison belongs to the agents-md mod, the built-in plugin that loads `AGENTS.md` when its option is `claude-md-or-agents-md` or `claude-md-and-agents-md`.